`user_config` is the block of an MCPB manifest that defines install-time settings, which the host surfaces in its UI. Each setting can carry fields such as `type`, `title`, `description`, `default` (which may use `${HOME}`) and `required`. Per the build-mcpb skill in Anthropic's mcp-server-dev plugin, `type: "directory"` renders a native folder picker and `sensitive: true` stores the value in the OS keychain.

```json
"user_config": {
  "rootDir": {
    "type": "directory",
    "title": "Root directory",
    "description": "Directory to expose. Defaults to ~/Documents.",
    "default": "${HOME}/Documents",
    "required": true
  }
}
```